Building a dashboard, listing the accepted risks now in effect, and checking stored events for accuracy all call for the present state of claude.ai Security posture, which the Compliance API's current-results endpoint supplies. Feeding a SIEM (security information and event management) system, raising an alert on a risky change, and tracing who accepted a risk, at what time, and up to what date call for recorded changes. Those arrive through the Activity Feed. Both paths require the Compliance API to be enabled first.